**Q: What safeguards does the Corporate Counsel Plugin in claude-for-legal have against bad cites, privilege slips or sending something by mistake?**

The README for Anthropic's Corporate Counsel Plugin (`corporate-legal`) describes three guardrails, one for each of those worries. First, citations are tagged by source, so the reviewing lawyer can tell which ones came from a research tool and which ones need checking. Second, privilege markers are applied conservatively, in the README's words "so nothing waives by accident." Third, consequential actions are gated behind explicit confirmation, and the README names filing, sending and executing as such actions. These guardrails support the plugin's basic rule that every output is a draft for attorney review rather than a legal conclusion.